A museum guide app sends Claude a prompt whose parts change at very different speeds. Its lookup functions and house style barely move, the exhibit notes rotate, and the visitor's chat grows each minute. The developer wants each part reused on its own schedule. Prompt caching in the Claude Messages API allows this through cache breakpoints, which are `"cache_control": {"type": "ephemeral"}` markers on individual blocks. One request can use all four breakpoints, giving four segments:

1. Tool definitions, marked on the last tool.
2. Static system instructions, which rarely differ between requests.
3. RAG documents, the retrieved knowledge base text, here the exhibit notes.
4. Conversation history, marked on the final user message.

In this arrangement, swapping exhibit notes leaves the tools and instructions cached, and appending a visitor's question without altering earlier content reuses all four segments.